**Finance wants Claude Code spend per model before approving more adoption. Where do I get numbers for the slide deck?**

Query the Claude Code Analytics API (`/v1/organizations/usage_report/claude_code`), which is part of the Admin API on the Claude API. Its daily data includes token usage and estimated costs, split by Claude model. Label the cost figures as estimates when you present them, since that is what the API reports.

You can export the data to build executive dashboards and reports for management teams. Making the internal case to justify and expand Claude Code adoption is one of the API's intended uses. The same endpoint also returns productivity metrics such as sessions, commits and pull requests, so your deck can set estimated cost beside output.